`/reload-plugins` is the Claude Code command mentioned in the summary printed after some plugin installs. That summary has two forms: it says the plugin is already active in the current session, or it mentions `/reload-plugins`, and in that case Claude Code runs the reload on its own. The user has to act in only one situation. If the reload warns that the next message would re-read the whole conversation, this command activates the plugin anyway:

```
/reload-plugins --force
```